**Timeline: Otter From Its Own Model to Meeting Avatars**

This sequence follows Anthropic's case study on Otter, the AI Meeting Assistant, which does not give calendar dates for the stages.

**The year before the case study.** Otter announced that it had used its own model to summarize over 50 million meetings.

**The evaluation.** Otter weighed performance, cost and security, and decided to switch to Claude from another large language model provider.

**The integration.** Moving between platforms involved logistics, but Otter completed the work with no delay to its launch.

**At the time of the case study.** Otter was processing millions of meetings every day, and the case study said Claude's help let it draw more valuable insights from them. Richard Tasker, Director of Product Management at Otter, said the product was "no longer just a transcriber." He valued its role as a system of record for conversations, and described it as evolving into an assistant that helps people do their jobs better and finish work faster.

**The envisioned future.** Otter expects intelligent AI meeting agents to take on increasingly sophisticated roles in workplace communication and collaboration. Tasker put it this way: "When my avatar joins a meeting, it will know everything I know: every conversation, document, Slack message, and email." In that vision, such avatars would represent users in some meetings while humans concentrate on higher-value work. The case study presents this stage as a vision for the future.